Three hundred thousand characters of sublease text amount to roughly 108,000 input tokens by Anthropic's estimate for legal summarization. That is about 8,000 tokens beyond the 100,000-token line where Claude Haiku 5.5 switches to its higher long-prompt prices. Other documents may land above or below that line. The way to check a specific one is the Claude API's token counting feature, with the model set to `claude-haiku-5-5`.